A QA engineer at a logistics software vendor is writing tests for a tool that removes allow-or-block entries from Claude Tag. Her mock server returns one generic "bad request" reply, and she wants it to cover the real variations.

The tool calls Delete Bundle Domain in the beta Claude API, `DELETE /v1/organizations/claude_tag/bundles/{bundle_id}/domains/{domain_id}`, which deletes one such entry, a Bundle Domain. Three error codes of this method come with HTTP status 400:

- `bundle_attachment_not_supported`
- `bundle_on_call`
- `domain_read_only`, which means the Bundle Domain is read-only

Each code is the value of `error.details.error_code` in the response body, so her mock should place it there. Three test cases cover these codes. A further case is useful for the general Claude API HTTP errors, which any method can also return.